# Troubleshooting: Claude Code streams that fail behind an LLM gateway

Claude Code consumes a streaming inference response one event at a time, as each event arrives. A gateway that relays traffic between Claude Code and the model provider can therefore break a session just by changing how the stream is delivered. Match the symptom to its cause.

**Claude Code stalls with no output.**
The gateway may be holding the response until it is finished and only then sending it. Turn off buffering for inference responses so that events flow through as the upstream produces them.

**Claude Code acts as though the connection dropped, yet the gateway closed the body cleanly.**
Check whether the closing events were relayed. Claude Code needs the whole event sequence, in its original order, up to and including the final `message_delta` and `message_stop`. A body that ends after a content block has begun but before that last `message_delta` counts as a dropped connection, however cleanly it closed.

**The response aborts partway through a long thinking pause.**
Claude Code gives up on a stream when it receives no bytes for longer than its streaming idle timeout. While the model is thinking, the upstream's server-sent events (SSE) `ping` events may be the only traffic, so stripping or buffering them can trigger the abort. If your gateway translates from an upstream that sends no pings, such as Amazon Bedrock's binary event stream, have the gateway emit `ping` events of its own.

**Streaming can't be parsed on the Amazon Bedrock InvokeModel format.**
For `/model/{model}/invoke-with-response-stream`, Claude Code expects Bedrock's binary body with the `Content-Type` `application/vnd.amazon.eventstream`. Converting that body to server-sent events makes it unreadable to Claude Code, and so does rewriting the header.